A help-desk technician at a university research lab gets a ticket from a graduate student: the lab's approved tool servers are missing from Claude Code, although the lab manager says they were deployed yesterday. The technician asks her to run `claude mcp list` and send the output.

None of the servers from `managed-mcp.json`, the administrator-deployed file that defines Claude Code's fixed MCP server set, appear in it. The output does have an `MCP config diagnostics` section, and it lists errors for the enterprise config.

When the file's servers are absent and that section reports such errors, the remedy has two steps. The administrator fixes the listed errors, and then the user restarts Claude Code. The technician forwards the diagnostics to the lab manager and tells the student to restart once the correction is in. A healthy result lists only the file's servers and any provided through `managedMcpServers`.